**App Attest in the Claude Platform release notes**

App Attest appeared in a Claude Platform release note dated January 5, 2027. The note reported that iOS and macOS apps using App Attest could now call Claude Opus 5.6 (`claude-opus-5-6`) and Claude Fable models. Two conditions framed the change: the app ran on iOS or macOS, and it used App Attest. Claude Fable was named as a family of models, while Claude Opus was named with its version, 5.6.